The `curl -I` check against an organization's Git host, one of the post-deployment tests for Claude Code's example `settings-hipaa.json`, shows reach only:

```
curl -I https://github.example.com
```

The real Git host replaces the placeholder. An HTTP response does not prove that authentication works. `git` against a private repository can still fail to sign in, because the file hides SSH keys, `~/.git-credentials`, `~/.netrc`, the GitHub token variables, and the `gh` configuration from sandboxed commands.